**Following the console path to the offering's name**

Opening the Claude Console (`platform.claude.com`) from inside the Google Cloud console is how one of the two Google Cloud offerings is managed: Claude Models on Google Cloud (Anthropic managed), whose option carries the label **Anthropic managed**. Staying in the Google Cloud console for management, with Claude models shown in Model Garden, describes Claude Models on Google Cloud (Google managed).